**If I report a bug in our engineering channel and tag Claude, does Claude Tag just suggest a fix for me to paste? And if it opens a PR, is that under my name?**

With your codebase connected to the channel by an admin, Claude Tag goes further than a suggestion. Claude reads the code, writes the fix, and opens the pull request itself. The pull request is opened under Claude's own account, not yours.

You can follow the work without leaving the conversation, because Claude reports each step back into the thread where the bug came up. A bug fix counts as a bigger task, so expect a quick acknowledgment first, with the work continuing in the background.